A paralegal receives an export of emails from the IT team and is asked to get it into the record of an open workplace investigation. He knows that the employment-legal plugin from Anthropic's anthropics/claude-for-legal repository has a skill for this, but he is unsure what to type.

The skill is `investigation-add`, and it takes two things in order: a matter name or slug that identifies the investigation, then the data, pasted or attached. Its argument hint reads "[matter name or slug, then paste or attach data]". For his email export, the form is:

```
/employment-legal:investigation-add [matter name]
[attach email export]
```

If he later has notes from an interview, he can paste them in:

```
/employment-legal:investigation-add [matter name]
[paste interview notes]
```

In both cases he replaces `[matter name]` with the investigation's name or slug.